The preview wire format of Claude Managed Agents event deltas (beta) is intentionally unlike Messages API streaming, so an accumulator written for the Messages API does not carry over unchanged. Deltas have the type `content_delta`, not `content_block_delta`. Individual content blocks get no start or stop events, and the previewed event has no stop event of its own. After a single `event_start`, only `event_delta` events follow. The preview is finished when the buffered `agent.message` arrives, or closed at `span.model_request_end` if it is still unreconciled.